Editing a Slack message does not act as a request in Claude Tag, the product that puts Claude in a team's Slack channels. An edit doesn't start a new task, and it doesn't re-address Claude. This holds even when the edit adds `@Claude` to the message. In a thread with a session, edits reach Claude only as notes, and replies are what Claude responds to.